**`hook_definitions` in Claude Code telemetry**

`hook_definitions` is the only place in Claude Code's OpenTelemetry output where the hook configuration appears, and that configuration is where an HTTP hook's URL would be found. Setting the environment variable `OTEL_LOG_TOOL_DETAILS=1` is not enough by itself to record the URL, because `hook_definitions` also needs detailed beta tracing. The variable adds command strings, server and tool names, and tool input to audit events, but an HTTP hook's URL requires both pieces.